Showing each round's diff for a yes/no before it runs is the non-default mode of an eval hill-climbing loop, which otherwise applies changes to a Claude-powered app and has them reviewed afterward. It becomes the recommended mode for certain artifacts: customer-facing copy, legal, medical or regulated content, and anything the app's owner has said a human must own. The decision is saved as `approve_each_round` in `_state.json`.